Anthropic's Message Batches API is the part of the Claude API built for work that doesn't need an immediate answer. It takes Messages API requests, processes them asynchronously and charges 50% of standard prices. Over HTTP, a batch is sent to `POST /v1/messages/batches`. Java programs using the Anthropic Java SDK reach the same feature from the client object:

```java
client.messages().batches()
```

Methods such as `create(...)`, `retrieve(...)` and `resultsStreaming(...)` are called on that object.